**Q: I work on the API package some days and the web package on others. I've been rewriting `claudeMdExcludes` every morning to hide the one I'm not using. Is that the intended workflow?**

It isn't. In Claude Code, `claudeMdExcludes` (the setting that stops matching CLAUDE.md files from loading) is a static list, not a switch you flip per task. It is meant for directories you never work in at all, like another team's package or legacy code.

For shifting focus, change where you start Claude. Launch `claude` from `packages/api/` on API days and from `packages/web/` on web days. Starting in a package directory loads that directory's CLAUDE.md and its parent directories' files, so the sibling package's instructions stay out of context and your exclusions never need editing.